**What does "context awareness" mean for Claude?**

*I took it to mean Claude understands the topic of a conversation. A coworker says it's narrower than that. Who's right?*

Your coworker. Context awareness is a model's ability to track how much of its context window remains, its "token budget," throughout a conversation and to manage tasks against the space left. Just two models have it: Claude Sonnet 4.5 and Claude Haiku 4.5.

Availability narrows that further. Claude Sonnet 4.5 is retired on Anthropic-operated platforms, while partner-operated platforms set their own retirement schedules. If you're building an agent whose work crosses from one window to the next, the memory tool pairs well with context awareness for managing those context transitions.